Three tools named `search_hotels`, `hotel_details` and `compare_hotels` appear together in one Claude marketplace listing. They belong to a server whose stated job is to query Tripadvisor's data on hotels. The listing that offers this set of three tools to Claude is the Tripadvisor plugin.